**How the Compliance API records Claude Science network allowlist changes**

The Compliance API activity feed, read with `GET /v1/compliance/activities`, reports changes to an organization's settings as `ClaudeOrganizationSettingsUpdated` activities. Such an activity has an `updates` array. A setting-change entry in that array has a `type` that names the setting, along with `current_value` and `previous_value`. Both value fields are optional and can be null.

Two entry types concern the network allowlist of the standalone Claude Science desktop app, and they answer different questions.

The first is about who is in charge of the list. `claude_science_managed_network_allowlist_enabled` appears when someone changes the setting that places the allowlist under the organization's management, instead of leaving each member to manage their own. Its values are boolean or null.

The second is about what the list contains. `claude_science_network_allowlist_changed` appears when the hostnames on the organization's allowlist change. That list applies to members while the organization manages it, so the two entry types are best read together.

An entry of the second kind carries whole lists. Each array is the organization's complete saved allowlist at that moment, with built-in and custom domains together. Hostnames are lowercase, and each may carry the prefix `*.`. In this entry, with placeholder hostnames, one domain was added:

```json
{
  "type": "claude_science_network_allowlist_changed",
  "previous_value": ["data.example.org"],
  "current_value": ["data.example.org", "*.example.net"]
}
```

Finding what was added or removed takes a comparison of the two arrays.